**Internal paperwork versus a document for the regulator**

A paralegal who is new to a company's legal team is filing the assessments in a shared folder. He asks his supervisor whether these are the same papers that a company would hand to a regulator.

They aren't. The assessments were drafted with the pia-generation skill in the privacy-legal plugin of Anthropic's claude-for-legal repository. That skill produces the internal Privacy Impact Assessment (PIA), which captures a conversation with the product team about what data is used, why, for how long, who sees it and what could go wrong. It does not write a DPIA, the impact assessment prepared for a supervisory authority. The skill describes the DPIA as "a more formal document with specific regulatory requirements."

He should file the drafts as internal assessments. The skill treats submitting a DPIA to a regulator as a separate, consequential act that is gated behind an explicit yes.